**Ranking question: for agents that run unattended, what cuts Claude API spend the most without hurting quality?**

Prompt caching comes first and batch processing comes second. Both count as free levers, meaning they lower the bill without lowering output quality. Batch processing takes 50% off all tokens in a request, in exchange for asynchronous results that arrive within a 24-hour expiry window, so it suits evaluation runs, backfills and scheduled jobs. Batch requests are also single-shot, with no tool loop in the middle of a batch. Check how your agents are hosted before counting on that second lever: batch processing is not available for Claude Managed Agents sessions.